**Q: Demo is Thursday, our Ultra plan's API credits will be gone by Tuesday, and the refresh is next week. How do we avoid going dark?**

You have two options, both on the Billing page of the Claude Console (`platform.claude.com/spending/billing`): purchase credits, or turn on auto-reload. Use the Console organization that is linked to your plan.

After the monthly credits included with a Claude Max, Ultra, or Team plan are spent, Claude API requests continue on purchased credits. Auto-reload adds credits to that purchased balance. It watches only the purchased balance and reloads when that balance reaches your threshold, even if included credits remain. With no credits of either kind, requests stop until the next monthly credits arrive.